**Q: When `/ip-legal:oss-review` can't work out what license a package is under, does it just assume the package is fine to use?**

No. The oss-review skill, part of the ip-legal plugin in Anthropic's claude-for-legal GitHub repository, checks open source license compliance. It tells Claude that a license it cannot confidently classify must be flagged as "needs review" and must not be called permissive. Permissive is one of the six classes the skill sorts packages into, alongside weak copyleft, strong copyleft, public domain, non-OSI and unknown, and it is never the fallback. The skill says an unclassified dependency should stop a ship decision rather than slip through, and anything flagged as license-unknown goes to an attorney before the dependency ships or the code is released.